**Timeline: from the launch of Skills to Anthropic's skills guide**

**October: Skills launch.** Anthropic launched Skills, which let people teach Claude a workflow for consistent reuse, in the October before the guide appeared.

**October to January: interest from four groups.** Looking back on January 29, 2026, Anthropic reported strong interest since the launch from several kinds of users. Developers wanted Claude to follow specific workflows consistently. Power users were automating repeatable tasks, with document creation and research processes given as examples. Teams were looking to standardize how Claude operates across their organization. MCP connector builders were pairing their integrations with reliable workflows.

**A shared need emerges.** Anthropic described a "common thread" running through these groups: people wanted more detailed guidance on building effective skills, "from planning and structure to testing and distribution."

**January 29, 2026: the guide is published.** To meet that need, Anthropic released "A complete guide to building skills for Claude" as a download. It deals with building, testing and distributing skills, whether a skill serves a standalone workflow or an MCP-enhanced integration.

**After reading: a first skill.** The announcement also set an expectation for newcomers. Using the skill-creator, building and testing a first working skill should take about 15-30 minutes, according to Anthropic, provided that the builder knows the top 2-3 workflows they want to automate.